## Switching accounts deletes but doesn't revoke

Moving Claude Code to a different Claude account or a different organization wipes the developer's in-app Google, Workforce Identity, or Entra ID sign-in from the computer, and nothing is revoked in the process. The end of the sign-in to an organization managed through the Enterprise Admin Console has that effect as well. Repeating a sign-in with an unchanged account and organization keeps the in-app sign-in in place. The command behind these account and organization switches is `claude auth login`.